Noor, a front-end developer, is already in the Code tab of the Claude Desktop app when she remembers a conversation she started from the Claude Code CLI last week. She recalls the branch it was on but has no session ID.

She can pick it up from inside Desktop with `/resume`:

1. Close the session in the terminal.
2. Type `/resume` in the Desktop prompt box. Desktop lists the sessions she started from the CLI on this computer.
3. Search by title, folder, or branch, and preview where each session left off.
4. Select the session, which continues in the app with its full conversation and context.

The branch search finds her session without an ID. The command is available only in local sessions, so it won't work if Noor is in an SSH, WSL, or cloud session in Desktop.